**`unsafe` and `clippy::pedantic` in the Anthropic SDK for Rust**

In the library code of the Anthropic SDK for Rust (the `anthropic` crate), `unsafe` is forbidden and the Clippy lint group `clippy::pedantic` is on. The crate-wide exceptions are listed in `src/lib.rs`, and each comes with its reason. Any other `allow` attribute goes on the one item that it is for. These rules are among the style notes in the CLAUDE.md file of anthropics/anthropic-sdk-rust.